How can one model search about 22 million tokens when its context window holds less than that? One working pattern is to cut the material into pieces, give each piece a fresh session, pass the findings so far into every new session, and finish with a separate session that pulls the results together. Anthropic did this with 201 parts for models running alone, and the final assembly session, which had no subagents, ended orchestrated configurations too. The setting was its internal defect-search benchmark on Claude Managed Agents.